**Q: I'm just getting started with Zoom Contact Center. What permissions cover the basic address book operations?**

Five granular OAuth scopes cover them, according to the reference in the Zoom plugin from Anthropic's knowledge-work-plugins repository:

```
contact_center:read:address_book:admin
contact_center:read:list_address_books:admin
contact_center:write:address_book:admin
contact_center:update:address_book:admin
contact_center:delete:address_book:admin
```

The first goes with getting a single address book and the second with listing address books. The third is for creating an address book, the fourth for updating one and the fifth for deleting one. Getting and listing both use the `read` action, but listing has its own resource name, `list_address_books`.